A junior analyst at a small wealth firm has to brief a senior partner on one stock and is tired of collecting forecasts, past accounts, price moves and economic figures from separate places. The `/research-equity` command covers those four areas in one workflow. It belongs to the partner-built LSEG Financial Analytics Plugin in Anthropic's financial-services GitHub repository, and it generates a comprehensive equity research snapshot combining analyst consensus estimates, historical financials, price performance and macroeconomic context.

The command draws on LSEG quantitative analytics, historical pricing and macroeconomic data tools. Like the plugin's other commands, it chains several LSEG tool calls into one analysis, so the analyst does not call each tool one at a time. The analyst runs `/research-equity` with the company's ticker, and the findings come back as a structured research note.